Two-week travel itineraries are dragging down the average score of a Claude-powered trip planner. Reading the outputs, the developer finds that many end abruptly on day nine or ten because they ran out of allowed output length, and the grader marked each one wrong.

The `/claude-api build-eval` layout handles this with the `status` field on each `results.jsonl` row. The value is `ok` for a normal response and `truncated` when the response hit `max_tokens`. The eval report counts the truncated rows and leaves them out of the means, so a clipped answer is not scored as a wrong one. The runner should set the field for every case, alongside `stop_reason`:

```json
{"prompt_id": "trip-14", "status": "truncated"}
```

The average then reflects completed itineraries, while the count shows how many were cut short.